**Messaging a Claude Managed Agents session without an interactive terminal**

An agent such as Claude Code that sets up self-hosted Claude Managed Agents for a person may have no interactive terminal. It can still talk to a session through the `ant` CLI in two steps. The message goes out with `ant beta:sessions:events send`, and the answer is then retrieved with `ant beta:sessions:events list`. This pair stands in for the chat command that requires interactivity, `ant beta:sessions connect`.